A dashboard that groups Claude API Messages calls by how they ended needs seven buckets. A natural finish is `end_turn`, an exhausted output limit is `max_tokens`, and a matched custom stop sequence is `stop_sequence`. A request to run a tool shows up as `tool_use`, a resumable pause as `pause_turn`, and a safety decline as `refusal`. Output that failed to fit the developer's schema is labeled `schema_enforcement_failed`. The label for any given call comes from the response's `stop_reason` field.